**yolo-inference (Ultralytics YOLO plugin)**

The `yolo-inference` skill belongs to the Ultralytics YOLO plugin in the Claude marketplace. Its description says to use it when testing, running or deploying Ultralytics YOLO inference, in Ultralytics Platform or in code, on images, video, webcams or streams. In Platform it covers Platform Predict and dedicated endpoints. In code it covers the Python method and the CLI command:

```python
model.predict()
```

```
yolo predict
```